**Q: Required fields for an MCP `tools/list` request? Is `params` optional?**

No, `params` is required. In the Model Context Protocol (MCP) 2026-07-28 schema, the `tools/list` request type is `ListToolsRequest`, and all four of its fields must be present:

```typescript
interface ListToolsRequest {
  jsonrpc: "2.0";
  id: RequestId;
  params: PaginatedRequestParams;
  method: "tools/list";
}
```

`jsonrpc` is the literal string `"2.0"`, `id` is a `RequestId`, `method` is fixed to `"tools/list"`, and `params` has the type `PaginatedRequestParams`. The type inherits from `PaginatedRequest`: `jsonrpc`, `id` and `params` come from that parent, and `method` overrides the parent's field. The generic `JSONRPCRequest` marks `params` as optional, which can mislead people, but `ListToolsRequest` does not.